A team that handles a high volume of data subject access requests (DSARs) may be offered a response template built from its systems list. Any team finishing setup may also be asked whether it has a customer data processing agreement (DPA) in the queue to review, or whether it wants its privacy policy diffed against actual data collection, because "Sometimes those drift." These are the first tasks that Claude is told to propose by the cold-start-interview skill of Anthropic's privacy-legal plugin in claude-for-legal.